**The content-rich prompt example**

The "content-rich prompt example" in the appendix of Anthropic's guide "Scaling agentic coding across your organization" shows a debugging request for Claude Code. It opens with a one-line task and then adds environment information, full error information, the browser console error, reproduction steps, expected vs. actual behavior, relevant code files, visual context, additional context and a list headed "What I've tried".

```
claude-code --task "Debug authentication failure in user dashboard - getting 500 errors on login attempts"
```